A team lead gets the same vague message from colleagues every week: "Claude Code is acting up." She wants a short triage list so that people can help themselves.

Claude Code has four commands for trouble, matched to different symptoms. If the session took a wrong turn and the edits should be undone, `/rewind` rolls both code and conversation back to a checkpoint. If the installation or configuration looks faulty, `/doctor` runs a setup checkup that diagnoses those issues and can fix them. If the problem appears at runtime, `/debug` diagnoses runtime issues. If it looks like a bug worth reporting, `/feedback` reports it with session context attached.

Her list stresses that `/doctor` concerns setup and `/debug` concerns runtime, since those two are easy to mix up.